**My tool ran even though the turn ended in `schema_enforcement_failed`. SDK is current, `run_tools_eagerly` is on. Connected?**

That setting can explain it. In the beta tool runner of Claude's Python SDK, `run_tools_eagerly` (`runToolsEagerly` in TypeScript) allows a complete tool call to run before the turn stops. If the turn later ends with `schema_enforcement_failed`, the call may already have executed. That stop reason is how models later than Claude 5.5 can flag the rare response that doesn't match your schema.

Normally the runner doesn't execute a failed turn's tool calls, and eager running is one of the exceptions. Keep the option off for any tool with side effects, such as one that writes a record or sends a message.